# Briefing: the five AI governance agents in Claude for Legal

**Subject.** The `ai-governance-legal` plugin, part of Anthropic's anthropics/claude-for-legal repository on GitHub, has five named agents, each started by a slash command.

**Proposed uses.** When someone proposes a new use of AI, the AI Use Case Triager classifies it against the user's registry. Its command is `/ai-governance-legal:use-case-triage`. The AI Impact Assessor, run with `/ai-governance-legal:aia-generation`, carries out an AIA (AI impact assessment) across the regimes in scope.

**Vendors.** The Vendor AI Reviewer reads a vendor's AI terms with four concerns in view: training-on-data, liability, model-change and policy gaps. It is invoked as `/ai-governance-legal:vendor-ai-review`.

**New regulation.** The AI Reg Gap Checker diffs a new AI regulation against the user's current governance posture. The command is `/ai-governance-legal:reg-gap-analysis`.

**Drift.** The AI Policy Monitor looks back over saved work. Started with `/ai-governance-legal:policy-monitor`, it sweeps saved AIAs, triage results and vendor reviews for AI-policy drift. Those three categories match the kinds of output that the AI Impact Assessor, the AI Use Case Triager and the Vendor AI Reviewer produce.

**Limits.** Anthropic says that the Claude for Legal plugins do not represent its legal positions. A risk flag or a characterization of regulatory guidance is an aid to the reviewing attorney's own analysis, and the law in many of these areas is unsettled and evolving. Each output is a draft that a lawyer reviews and verifies.